Five topics make up a law school clinic's guide for one practice area: Intake, Pedagogy posture, Review gates, Cross-plugin checks, and Local rules and jurisdiction. Above them, two header lines say when the guide last changed and who authored it, with the supervising attorney's name read from CLAUDE.md, the plugin's configuration file:

```markdown
**Last updated:** [date]
**Authored by:** [supervising attorney name from CLAUDE.md]
```

This structure is the template that the `/legal-clinic:build-guide` skill follows in the legal-clinic plugin of Anthropic's claude-for-legal repository.